Admin analytics for skills and connectors are reduced in a Claude Enterprise organization with customer-managed encryption keys (CMEK). Usage in chat is left out, including chat in the unified Claude experience, which brings chat and Cowork together. Names of custom connectors are hidden, and names of custom skills and custom plugins are replaced with a placeholder. The changes apply both in the claude.ai analytics dashboard and through the Claude Enterprise Analytics API.